**Staying within an approved eval budget**

A user has approved a spending ceiling for improving a Claude API app, based on a stated number of rounds, repetitions and cases. Partway through, more reps or a different data split would exceed that ceiling. Quietly dropping cases to compensate is not allowed; the overrun has to be raised with the user first. The figures quoted and the figures run must agree, and the eval hill-climb's default remains the same case set in every round.